"Search by name, never browse" is the second tenant-scope rule in Anthropic's Small Business plugin. It applies to document stores such as Google Drive, M365, Notion and Dropbox. Every query to such a store must carry one of three things: the business name, the program or project name, or the exact file name that the owner gave. The rule also states that "Recent files" and unscoped folder listings are never a discovery path.